Oleksandr's internal access system looks people up by email address. His startup script for Claude Code cloud sessions worked for weeks, then broke when a colleague dispatched a session from the command line and no address came through.

In a Claude Code self-hosted environment (public beta on Team and Enterprise plans), a wrapper script whose credential exchange needs the creator's email reads `.act.email` from the session JWT, using the `self-hosted-runner decode-token` subcommand. That claim is not guaranteed. The token carries it only when the surface that created the session recorded it, and a CLI-dispatched session can lack it. Oleksandr's wrapper must handle that absence. Extracting the claim with `jq -re` rather than `jq -r` makes a missing email exit non-zero instead of yielding the string `null`. If his system could accept another key, `.act.sub` holds the stable Anthropic user ID.